`CreateWorkspace` or `UpdateWorkspace` supplies one half of the permissions for attaching a registered customer-managed encryption key (CMEK) to a workspace on Claude Platform on AWS, since attachment counts as a workspace operation. AWS KMS supplies the other half. The attaching principal must hold these permissions on the key in question:

```text
kms:DescribeKey
kms:Encrypt
kms:Decrypt
```

Both the workspace action and all three KMS permissions are needed by the same principal.